# UX writing guide: when to show a customer a billing or relink prompt

An app with linked billing (beta, Claude API) charges requests to a customer's Claude organization. A prompt should appear only when the customer can act on it.

**"Reconnect your Claude organization"**

Don't tie this banner to a 401 `authentication_error` on the customer's access token. The backend should first resend with the newest token or refresh the OAuth tokens. Show the banner only when the customer's user profile shows as **Unlinked**, the app holds no refresh token for them, or the refresh returns `invalid_grant`.

One status code can't drive the banner. Once a connection (the record that ties the customer's organization to a user profile) has ended, a request with its token may get the 401 or a 403 `user_profile_billing_not_authorized`, in no fixed order. A screen that words the two differently could flip between messages for the same event.

**"Check your spend cap, spend limit or credits"**

Show this for 402 `linked_organization_spend_limit_reached`. Address it to a person with the Admin or Billing role, and list all three items: the spend cap for the app, the organization's monthly spend limit and the credit balance. The response doesn't identify which applies.

**"Service unavailable on our side"**

Use this for 429 `enforced_spend_limit_reached`. The app's organization has reached its usage tier's monthly spend cap. The customer's cap for the app isn't involved, so a link to their billing settings would be misleading. A "Try again" button is misleading too, because resending doesn't help. The app's team requests a higher cap or waits until the next month begins (UTC).